**Q: I assumed only the person who tagged Claude can steer it. If my coworker replies in my thread with a fix, will Claude Tag ignore her?**

It won't ignore her. In a public channel, Claude has access to the team's tools and can be shaped by anyone there, through the channel's instructions and through corrections. Your coworker can reply in the thread with a correction, and Claude takes it. A DM with Claude cannot offer that.

One case works differently. If Claude is using your personal connectors, meaning tools such as a calendar or inbox set up in your own Claude account, those serve only your requests. Nobody else in the thread can direct that part of the work.